**Boss wants a one-line risk rating: could the OpenAI-compatible route into Claude stop working on us after an update?**

Low risk of breakage, but it's not Anthropic's first priority. OpenAI SDK compatibility has stable status on the Claude API platform. It is a compatibility layer that lets you evaluate Anthropic models from OpenAI SDK code you already have, after a few edits.

Anthropic's intention is for it to stay fully functional and to avoid breaking changes. That intention ranks behind the reliability and effectiveness of the native Claude API, which come first. The layer is also aimed mainly at testing and comparing model capabilities, so for most use cases it isn't considered a production-ready or long-term solution.